Claude in Amazon Bedrock is the name of the integration for Claude models available on the `bedrock-mantle` endpoint of Amazon Bedrock. It exposes the Messages API at the path `/anthropic/v1/messages`, and its streaming is done with SSE. This sets it apart from `bedrock-runtime`, where the APIs are `InvokeModel` and `Converse` and the encoding is AWS event-stream.